**What a forward proxy can see in an MCP tunnel (Claude Enterprise)**

An MCP tunnel in Claude Enterprise runs a tunnel stack inside your network. Two parts of that stack, the setup component and the tunnel client, can reach Anthropic through your network's HTTP forward proxy, even when that proxy intercepts TLS. The forward proxy belongs to your network. It is a different thing from `mcp-proxy`, which is the stack's own proxy.

TLS interception matters because the stack's connections carry tokens. An intercepting forward proxy can read any setup token. Whoever holds a setup token can add a certificate authority (CA) to the tunnel or revoke one.

The exposure widens when the forward proxy inspects all of the stack's connections, including the tunnel client's. It can then read the connect token and the tunnel hostnames as well. The two tokens together allow their holder to impersonate the stack's proxy, and for that reason you revoke the setup token once setup is finished.

MCP traffic is outside the forward proxy's view in either case. Requests to your MCP servers and their responses travel in a second TLS session, established between Anthropic and `mcp-proxy`, which sits inside the connection that the forward proxy inspects. Opening the outer connection does not reveal the content of the inner one.

| Item | Readable by a TLS-intercepting forward proxy? |
| --- | --- |
| Setup token | Yes |
| Connect token | Yes, if it inspects all connections |
| Tunnel hostnames | Yes, if it inspects all connections |
| MCP requests and responses | No |